A QA lead has a large test suite and assumes it will prove that a rewritten system still works. A colleague asks how many of those tests will even run once the code is in another language.

According to the feasibility prompt in Anthropic's Claude Code Migration Kit, `prompts/00-feasibility.md`, it depends on what each test touches. Tests that hit the public surface come along in the migration. Tests that import internals die with the old language. The report counts both kinds and gives three examples of each.

The prompt calls this "a gate, not an observation." Its reasoning is that the migration has no exit condition without a judge, meaning a check that runs against both the old and the new code through the public surface.